Hannah copied an agent conversation about her app's login system so she could try a different approach, but she isn't sure how to keep talking inside the copy. In the Claude Agent SDK for Python, `fork_session()` hands back a `ForkSessionResult`, and its `session_id` is the UUID of the new session. Passing that value as `resume` in `ClaudeAgentOptions` continues the fork:

```python
import asyncio
from claude_agent_sdk import fork_session, list_sessions, query, ClaudeAgentOptions


async def main():
    sessions = list_sessions(directory="/path/to/project", limit=1)
    if sessions:
        forked = fork_session(sessions[0].session_id, title="Try the OAuth approach")
        options = ClaudeAgentOptions(resume=forked.session_id)
        async for message in query(prompt="Switch the login flow to OAuth", options=options):
            print(message)


asyncio.run(main())
```

One limit matters if she plans to undo file edits. File checkpoints, the saved file states used for rewinding, are not copied from the original session, so she can't rewind the fork to a checkpoint captured before she forked.